**The organization check on a fallback credit token**

```text
fallback_credit_token: does not belong to this organization
```

With this 400 `invalid_request_error`, Claude Platform reports that a retry and the refusal it refers to came from different organizations. It applies to fallback credit, the beta feature (header `fallback-credit-2026-07-01`) whose token passes from a refusal to a retry on another model. Resend using whichever credentials the refused request used. On Claude Models on Google Cloud (Google managed) and Amazon Bedrock the same error ends with `this account` instead.